**Small print in a photographed form**

Tiny lettering on a photographed form tempts a developer to crop tightly around the words before calling the Claude API. That trade is discouraged when the crop removes key visual context and its sole purpose is enlarging the text. The better input for Claude Sonnet 5.6, or any other Claude model, keeps the surrounding context, shows important text at a legible size, and is neither too blurry nor too pixelated. These points are the image clarity and text recommendations for getting the best results from Claude vision.